**Q: Is "Claude Platform on AWS" just a new name for Claude on Amazon Bedrock?**

They are separate offerings, and they differ in two ways that affect your code and planning.

**Model IDs.** Claude Platform on AWS takes Claude API model IDs, using the dateless form where the Claude API has an alias. Amazon Bedrock has its own style. For Claude Opus 5.6:

```
Claude Platform on AWS:  claude-opus-5-6
Amazon Bedrock:          global.anthropic.claude-opus-5-6
```

**Lifecycle.** Claude Platform on AWS follows Anthropic's first-party model lifecycle, while Amazon Bedrock sets its own lifecycle dates. Check which of the two your account uses before choosing an ID or scheduling a migration.